# Briefing: details to check in Zoom Meeting SDK camera code

This briefing is for developers reviewing C++ camera code modeled on the Zoom plugin's Windows Meeting SDK examples (anthropics/knowledge-work-plugins). It covers three areas.

**Helper pointer handling.** The plugin's `CameraControlManager` sample keeps an `IMeetingCameraHelper*`, the object that steers a remote participant's camera, in `m_currentCameraHelper`. Two paths clear it. In `onCameraControlRequestResult(userId, result)`, any result other than `CameraControlRequestResult_Approve` drops the pointer, and only an approval starts camera movement. On release, the sample gives up control before dropping the pointer:

```cpp
void ReleaseCameraControl() {
    if (m_currentCameraHelper) {
        m_currentCameraHelper->GiveUpControlRemoteCamera();
        m_currentCameraHelper = nullptr;
    }
}
```

**Local camera access.** Device-level control of the user's own camera belongs to a different helper, `ICameraController`, which `GetMyCameraController()` on the `IMeetingVideoController` returns. It is Windows-only, and the example wraps the call in `#if defined(WIN32)`. According to the plugin's guide, the interface details depend on the SDK version, so reviewers should compare the code with the SDK headers.

**Interface completeness.** A class that implements `IMeetingVideoCtrlEvent` has more to override than the camera control and video order callbacks. The sample supplies empty stubs for seven other required callbacks:

- `onUserVideoStatusChange`
- `onUserVideoQualityChanged`
- `onActiveVideoUserChanged`
- `onActiveSpeakerVideoUserChanged`
- `onSpotlightedUserListChangeNotification`
- `onHostRequestStartVideo`
- `onVideoAlphaChannelStatusChanged`

Each stub has an empty body, as in `void onActiveVideoUserChanged(unsigned int userid) override {}`.